An organization on a Claude Team or Enterprise plan can decide whether its members reach their work account from phones and tablets, through Claude Mobile apps or a mobile browser, while access through Claude Desktop and a computer's browser stays unchanged. The choice belongs to Owners, Primary Owners, and anyone whose custom role carries Owner access. Limiting only certain roles requires an Enterprise plan. The control that does this is called Mobile app restriction.